The strongest prompt for a veterinary clinic's appointment-triage bot unexpectedly scored worst on a group of simple cases. The team argued for an afternoon over whether the Claude model was at fault or the test code was, with only summary numbers to point at.

Saving full per-case trajectories would have ended the argument. A trajectory holds every message, tool call and result, and error for one (case, rep), plus the grader's own inputs and outputs. With it, a surprising score can be traced either to a fact about the model or to a bug in the eval, without re-running anything.

That is why saving trajectories is the single highest-leverage habit for a debuggable eval. The distinction matters, because in practice the most surprising eval results usually turn out to be bugs in the eval rather than facts about the model.